Beatriz, a student building her first chat bot, has two blocks of code that let Claude answer messages. She is unsure where in her file they go and what they need imported.

Her project is a two-way Claude Code channel, an MCP server that pushes events into a session and offers a reply tool that Claude calls to respond. Channels are in research preview, and Team and Enterprise organizations must explicitly enable them. In TypeScript, the import sits at the top of the file with the others:

```ts
import { ListToolsRequestSchema, CallToolRequestSchema } from '@modelcontextprotocol/sdk/types.js'
```

The two `mcp.setRequestHandler(...)` calls, one per schema, go between the `Server` constructor and `mcp.connect()`:

```ts
// 1. const mcp = new Server(...)
// 2. mcp.setRequestHandler(ListToolsRequestSchema, ...)
// 3. mcp.setRequestHandler(CallToolRequestSchema, ...)
await mcp.connect(new StdioServerTransport())
```

`StdioServerTransport` comes from `@modelcontextprotocol/sdk/server/stdio.js`.